**Q: My understanding is that the root cause skill in Claude for Manufacturing wants the clocks checked first, before it looks for any patterns. Correct?**

Correct. The `root-cause-capa` skill tells Claude to verify time alignment, meaning that timestamps from the plant's different systems agree on one timeline, before running any pattern check. Its time-alignment reference sums up the order as "Verify, then correlate".

The outcome of that check also has a defined place. Claude is told to report it as part of the evidence appendix rather than as an assumption. The reference's concern is that a wrong timeline produces a spurious correlation stated confidently, which it considers worse than producing nothing.